Why might an application keep using the same Claude API version after a minor or patch update of the Anthropic TypeScript SDK? Updates within one major line do not move it, because the SDK's requests use the version of the API that was current at the release of that major line. All Claude API requests use some API version, and with this SDK the thing that changes it is an upgrade to a new major version.